**Q: If my workflow still seems too large for Claude Code, does Adam Ward say to drop it and pick something else?**

No. Adam Ward, the Anthropic field marketer who automated a weekly digest for sales reps with Claude Code, advises keeping the problem and using Claude as a thought partner to break it into steps. The suggestion belongs to his "start small" advice in an August 24, 2026 article: first pick the repetitive task you spend the most hands-on time on, and if that task still feels too big, work through it with Claude until it is divided into steps.